Halfway through a sales demo, Elena's slides vanished from the call without her touching anything. She asks Marcus, who maintains the company's browser meeting tool, whether the app can tell why that happened.

It can, because the Zoom Video SDK for Web fires `passively-stop-share` when the current user is forced to stop screen sharing. The reasons include 'PrivilegeChange' and 'AnotherShareStarted'. A related event, `share-privilege-change`, reports a changed share privilege in `payload.privilege`. The Zoom plugin's event-handling guide logs both:

```javascript
// You were forced to stop sharing
client.on('passively-stop-share', (payload) => {
  console.log('Forced to stop sharing:', payload);
  // Reasons: 'PrivilegeChange', 'AnotherShareStarted', etc.
});

// Share privilege changed
client.on('share-privilege-change', (payload) => {
  console.log('Share privilege:', payload.privilege);
});
```

Marcus adds both listeners. The next time a presenter is forced to stop sharing, the first handler logs the payload, and the second logs any new privilege value.